A label such as "`bedrock` only" in the self-hosted Claude Managed Agents configuration reference names the single provider, store, or secret manager that a setting works with. The server enforces the restriction at startup. A setting labeled for `bedrock` that is set while a different provider is in use stops the server from starting, and the similar labels for stores and secret managers behave the same way.